**Q: Total beginner here. What should I have ready before trying Agent Skills, like the PowerPoint one, in the Claude API?**

Four things get you started with Agent Skills, which give Claude specialized expertise for tasks like creating documents:

1. A Claude Console account. Sign up at https://platform.claude.com/, or sign in if you already have one.
2. A way to authenticate, such as signing in with the `ant` CLI (recommended for local development) or setting an API key.
3. A client SDK for your programming language. If you would rather skip the SDK, `curl` and `jq` together work instead.
4. Basic familiarity with making API requests.